Instructions typed to Claude in one conversation do not carry over to the next. That limit is why Anthropic suggests moving repeated workflows or specialized knowledge into project instructions or into Skills, the folders of instructions, scripts and resources Claude loads when relevant. The in-the-moment natural-language direction itself remains the main way people interact with Claude. Anthropic's guide "Skills explained," dated March 5, 2026, calls these instructions prompts and characterizes them as ephemeral, conversational and reactive.